`client.organization.workspaces.members.list` shares its paging behavior with three other Claude Admin API list calls in the Python SDK: `client.organization.users.list`, `client.organization.invites.list` and `client.organization.api_keys.list`. Iterating over the value that any of them returns fetches further pages automatically as the loop needs them. The `limit` argument controls how many items come back per page, so it puts no cap on the total, and the loop runs through the full result set.

```python
client = anthropic.Anthropic()

members = client.organization.workspaces.members.list(
    "wrkspc_01JwQvzr7rXLA5AGx3HKfFUJ", limit=10
)

# Visits every member, fetched ten at a time.
for member in members:
    print(f"{member.user_id}: {member.workspace_role}")
```